The same symptom in schema-constrained output from the Claude API doesn't always have the same cause on every model. Capitalization that differs in an enum value (one of a schema's fixed choices) is a case where the model matters. When you troubleshoot structured outputs, the group for which some causes differ is Claude 5.5 and earlier models.